**Reusing the `--web` viewer link in a second browser**

*I opened a Claude Managed Agents session with `ant beta:sessions connect --web`, and I expected the printed link to act like a normal URL I could paste into another browser later. It doesn't.*

The link is single-use and short-lived. The URL that the ant CLI (1.32.0 or later) prints for the session viewer can be opened one time, and that has to happen within 2 minutes of it being printed.

Refreshing the tab where you opened it is fine. Opening the viewer anywhere else means running the command again and using the URL from that run:

```bash
ant beta:sessions connect sesn_011CZkZAtmR3yMPDzynEDxu7 --web
```